Hana builds data pipelines for a weather-analytics startup. Her hourly job pulls a record of Claude Code's network traffic, and Tuesday's dashboard has a gap. Her own logs have rotated away, so she cannot tell whether the job skipped an hour or asked and got an error.

The Compliance API keeps a trace of these requests. A `ccr_agent_proxy_network_events_listed` activity records that a Claude Code network activity export was accessed for a given hour:

```
GET /v1/compliance/activities?activity_types[]=ccr_agent_proxy_network_events_listed
```

Two fields matter to her. The `hour` field holds the hour that was exported, in date-time format and in UTC, so she converts her dashboard's local time before matching. It is optional and can be null, which her script has to handle. The boolean `failed` is true when the export request did not complete successfully, and it points her to the hours worth requesting again.